**Our git log has a commit titled "adopt Jan 15 2025 Claude API changes" with no description. What would those have been?**

Anthropic's Claude API release on January 15, 2025, contained two changes.

The first made prompt caching, the feature for caching and reusing prompt content, easier to use. From then on, setting a cache breakpoint caused the API to read automatically from your longest previously cached prefix, that is, the longest opening portion of the prompt already in the cache.

The second concerned prefilling, where you supply the start of Claude's response yourself. That release made it possible to prefill Claude's response when using tools. The commit probably touches your cache breakpoints, your tool requests, or both.